Four pieces of information let a self-hosted Claude Managed Agents server trust an OpenID Connect issuer for single sign-on. First comes a label, which shows up in log lines and in each resource's recorded creator (`name`). Second is the issuer's URL, copied character for character from the tokens' `iss` claim (`issuer_url`). Third are the permitted `aud` values (`audiences`). Last is a way to assign roles, through group pairs (`roles`), a fallback role (`default_role`), or the two together. They form one entry in `auth.issuers`, a setting without a default value.